Fifteen minutes before a demo, a QA tester at a fitness-coaching startup finds that the Android app's live video class is misbehaving. She needs a short list of checks and has no time for a long read. The app was built on the Zoom Video SDK with help from the partner-built Zoom plugin in Anthropic's `knowledge-work-plugins` repository.

The `zoom-video-sdk-android` skill in that plugin has an "Operations" heading with a single entry:

```markdown
- [RUNBOOK.md](RUNBOOK.md) - 5-minute preflight and debugging checklist.
```

By the skill's description, `RUNBOOK.md` serves two purposes, a preflight check and debugging, and takes five minutes. The link is relative, so she finds the file beside the skill's `SKILL.md` in `partner-built/zoom-plugin/skills/video-sdk/android/`. It is listed separately from the skill's nine "Start Here" files, which include `troubleshooting/common-issues.md`.